**Tracing a missing reply back to an error**

A moderation batch ends on Claude's Message Batches API, and one post has no verdict because no message was ever created for it. The request may have been invalid, or an internal server error may have occurred. In both cases nothing is billed for that request. The explanation sits in `result.error`, formatted in the standard API error shape, and the result's type reads `errored`.